**The review role's access to cases and responses**

The review role, with the policy `anthropic-efs-review-<bucket_name>`, handles review files in the Enterprise Frontier Safeguards (EFS) Terraform file for a customer-held Amazon S3 bucket on Claude Platform. It may write to `review-cases/*` using SSE-KMS and naming the bucket's key, with no `If-None-Match` requirement. It may read and list both `review-cases/*` and `review-responses/*`. It has no permission to write or delete under `review-responses/*`.

```hcl
{
  Sid      = "ReviewWritesCasesNamingTheKey"
  Effect   = "Allow"
  Action   = "s3:PutObject"
  Resource = "${local.bucket_arn}/review-cases/*"
  Condition = {
    StringEquals = {
      "s3:x-amz-server-side-encryption"                = "aws:kms"
      "s3:x-amz-server-side-encryption-aws-kms-key-id" = aws_kms_key.retention.arn
    }
    StringNotEquals = { "aws:SourceIdentity" = "anthropic-efs-review-removal" }
  }
},
```